A bike-share operator's identity provider hands out day-long tokens. The developer of the nightly maintenance-summary job has heard of a one-hour limit and schedules the Claude API login for the token's final 30 minutes. It still doesn't pass.

Workload Identity Federation (WIF) exchanges an identity provider's JWT for a short-lived Anthropic access token, and its limit concerns the JWT's total lifetime, computed as `exp` minus `iat`. The time remaining plays no part. A 24-hour token measures 24 hours whenever it is presented.

That lifetime must not exceed the maximum configured for the issuer, which is 1 hour by default. The operator has two options: have the provider issue JWTs that last an hour or less, or change the maximum in the Claude Console, where it is configurable for each issuer.